**I'm about to have Claude rework a big multi-tab model. How should I set things up?**

Two practices apply before you let Claude for Excel, the Claude add-in for Excel, make broad edits. First, start with a trusted copy of the workbook before asking Claude to edit widely. Second, be specific about what you want changed. A request like "Change the discount rate to 8% and update dependent calculations" names the input, the new value and the scope, whereas "fix up this model" leaves all of that open. The add-in warns you before overwriting existing data, but you should still review the changes before you finalize the work.